**Connectors supported by Claude for Small Business**

The Claude for Small Business plugin works with 37 partner connectors, which link Claude to outside tools. They include Intuit QuickBooks, PayPal, HubSpot, Shopify, Salesforce, Gusto, Square, Stripe, Xero, Canva, Docusign, Google Workspace, Microsoft 365, Slack, and Zapier. Connectors are not required for most of the plugin: an owner with none can upload a spreadsheet or statement, and most workflows still run.